**Q: Already ran the web app import on my new PC. If I load my zip file now, do I end up with duplicate projects?**

You can avoid that. Claude Desktop on Claude for Government lets you use both the Claude for Government Web import and a zip file import from another computer. When the web import has already run on the new computer, Claude Desktop lists the projects found in both. Select **Merge into existing** so that each project appears once. Take care if you later remove an import: a conversation that's in both is deleted when you remove the older one, the lower entry under **Import history**. The zip file import requires version 6.6395.0 or later and your organization's permission.